Most of the capability gain in Claude Fable 5.2 shows up without going to the top of the effort scale, which governs how deeply the model thinks. The scale has five steps on this model. Two of them, `low` and `medium`, sit below the recommended starting point, while `xhigh` and `max` sit above it. A new integration should start at the middle step, `high`, which is the API default for Claude Fable 5.2.